Selling AI to risk-conscious legal departments depends on trust as well as technical performance, according to Anthropic's customer case study on Wordsmith, a maker of tools for in-house legal teams. The company found that a trustworthy brand made Claude "a much easier sell." Those words come from Wordsmith CEO Ross McNairn, who attributed lawyers' trust in Claude to "how seriously they take the ethical components."